**Is zero data retention decided per telemetry destination, or by something else? I can't work out what sets it for a given Claude span.**

The feature that produced the span sets it. Under Claude's OpenTelemetry API tracing, a span has the same zero data retention (ZDR) eligibility as its originating feature.

API tracing is ZDR eligible, and the applicable endpoint is `/v1/messages`. Restrictions apply to Covered Models. Claude Managed Agents isn't eligible for ZDR, so spans from Managed Agents sessions aren't either.

Once spans are delivered, the service you chose holds them outside Anthropic, under its own retention and access controls.